**I'm sponsoring an MCP SEP. Its traceability file lists ten MUSTs, and eight are marked excluded. Technically every row is filled in, so should I just wave it through?**

Look closer first. SEP-2484 (created 2026-03-27), the Model Context Protocol's conformance-test process rule, uses exactly that ratio as its example of a signal worth noticing. The traceability file maps each normative requirement to a check or a documented exclusion, so gaps become visible.

Eight exclusions out of ten has two possible readings. The SEP may be genuinely hard to test, in which case the tracking issues should say why; exclusions caused by framework gaps should link an `issue`. The other reading is that the test author stopped early, and then you, as sponsor, should push back.